# How the Anthropic Terraform Provider Checks for Breaking Changes

The Anthropic Terraform provider manages an Anthropic organization and its Claude Managed Agents resources as code. It is public beta software, and Anthropic notes that there may be breaking changes as development continues, which can require updates to a user's configuration. Its repository, `anthropics/terraform-provider-anthropic`, includes a tool that detects such changes. The tool is called tfcompat and lives in `tools/tfcompat/`. The continuous integration (CI) job named `breaking-changes` runs it on every pull request.

## Two builds, one set of configurations

tfcompat works by comparison. It builds the provider twice: once from the base, which is the branch that the change targets, and once from the head, which is the code that contains the change. It then takes the same Terraform configurations and runs Terraform's validate and plan on them under each build.

## What counts as a failure

The base build sets the standard that the head build is measured against. The check fails when the head does any of three things that the base did not do:

- it rejects something,
- it replaces something, or
- it changes something.

The condition is relative in each case. A rejection, replacement or change counts as a breaking change when it appears under the head build and did not appear under the base build.

## Scope of the run

The check stops at validate and plan. It applies nothing, and the whole run takes place offline.